**Q: I edited a deck in Claude on my iPhone but can't find how to change who it's shared with. Are artifacts different on each app?**

Yes, and sharing settings are the gap on mobile. In Claude for iOS and Claude for Android you can ask for a design, deck, or doc in any chat, view the result in the Artifacts tab, and edit it. Changing sharing settings takes Claude on the web or Claude Desktop.

Web and Desktop cover the full set: creating, editing, and sharing artifacts, plus starting from a template. Claude Code works with artifacts too, on every plan that includes it. It can publish session output as an artifact, or make designs and docs.